**Q: I'm writing a small wrapper around Anthropic's Admin API call that fetches a single API key. Is the version header mandatory there, and what value goes in it?**

On the Admin API's Retrieve API Key endpoint (`GET /v1/organizations/api_keys/{api_key_id}`), `anthropic-version` is an optional header, and its value is a string. Anthropic's example request for this endpoint does send it, with the value `2026-10-21`:

```bash
curl https://api.anthropic.com/v1/organizations/api_keys/$API_KEY_ID \
    -H 'anthropic-version: 2026-10-21' \
    -H "Authorization: Bearer $ANTHROPIC_API_KEY"
```

Your wrapper can therefore treat the version header as an optional setting, and use `2026-10-21` if you want to match that example. Authentication is not optional: the endpoint requires an Admin API key, which the command above passes as a Bearer token.